# Troubleshooting: a Claude Code session didn't get the message

These entries cover cross-session messaging, in which Claude uses its `SendMessage` tool to send text to another of your Claude Code sessions. Run `/list-agents` to see the sessions Claude can reach.

**The result begins with `Not sent`.** Look for `can't receive cross-session messages (off in that session)` on the target's row. Either messaging isn't available in that session, or its `crossSessionInbound` setting is `refuse`. Claude Code stopped the message before it left your machine, and the result names the reason. Fix the cause in the target session. A later listing then omits the condition, and Claude can send.

**The send worked, but the row says `offline`.** The target's Remote Control connection has dropped. The message goes through and arrives only once that machine reconnects.

**The two sessions can't reach each other on one computer.** Check for a boundary between them. Container and host sessions can't message each other, and neither can WSL 2 and native Windows sessions. Sessions in the same container can, including on a self-hosted runner.

**The receiver shows a notice, but its Claude never saw the text.** Check `crossSessionInbound` there. The value `hold` shows a notice without delivering, and held messages are released if `accept` later applies. The value `accept` delivers each message, and `refuse` drops each one.

**The receiving Claude is busy.** Press `Ctrl+O` in that session and scroll to the end of the transcript. On v2.1.309 or later, a message Claude hasn't received yet is listed under `Waiting to be delivered`. The same viewer shows the full text of delivered messages, as does clicking a shortened preview in fullscreen rendering or starting the session with `--verbose`.